Perhaps only some of your organization's workspaces should feed spans to a given observability platform, or perhaps every one should. A Claude OpenTelemetry destination lets you decide this in the Console form, with **Selected** for chosen workspaces, **All except** for leaving some out, and **All** for the full set. These three options are the values of the destination's **Workspaces** field.